**I'm writing a cleanup job for old projects. Can Anthropic's Compliance API delete projects in the new projects experience, and does it only remove the project itself?**

It can delete them, and the effect goes beyond the project. Since December 11, 2026, the Compliance API can delete projects in the new projects experience and their files. Deleting one of these projects also deletes its remote sessions, and that can affect chats that continue in those sessions. Order your job so that it exports whatever you must keep first and deletes afterward. Anthropic's guide "Delete a project or file in the new projects experience" describes the operation.